**When a mod test can check the effect of a button press**

After a Claude Code mod test presses a button, the check can come on the following line, because the awaited press resolves only once the mod's handler for it is done. The button itself is picked out by the `key` that the mod assigned when drawing it. Both properties belong to the methods of the handle from `$.ui.mount`, the call that draws a render site through the mod's `ui.render` hook. Here `ui` is that handle, in TypeScript.

```typescript
await ui.press({ key: 'more' })
expect(await ui.find({ type: 'Text', text: 'Count: 2' })).toBeDefined()
```